**Q: I'm new to the skill-creator skill. Once I've typed my comments into the review page, how does Claude get them, and what does that data look like?**

The skill-creator skill, in Anthropic's claude-plugins-official GitHub repository, tells Claude to read a file named `feedback.json` once you say you have finished reviewing. The file holds a `reviews` array with entries for the test runs. Each entry has a `run_id` such as `eval-0-with_skill`, your `feedback` text and a `timestamp`. A top-level `status` field carries a value such as `"complete"`:

```json
{
  "reviews": [
    {"run_id": "eval-0-with_skill", "feedback": "the chart is missing axis labels", "timestamp": "..."},
    {"run_id": "eval-1-with_skill", "feedback": "", "timestamp": "..."},
    {"run_id": "eval-2-with_skill", "feedback": "perfect, love this", "timestamp": "..."}
  ],
  "status": "complete"
}
```